**Q: How much time should I block out to learn Agent Skills on the Claude API, and will I have anything to show at the end?**

Anthropic's Agent Skills API quickstart is built to take under 10 minutes, and its end product is a PowerPoint presentation generated through the Claude API. It teaches document creation by walking through that one deck. You begin by listing the available Skills with the Skills API, which shows `pptx`, `xlsx`, `docx` and `pdf`. From there you learn three things: how to enable Skills, how to make a request, and how to access the file that was generated. Have a Claude Console account ready, along with a client SDK for your language or `curl` and `jq`.